The scope of a replacement key on Claude Platform should normally match the workspace of the legacy workspace key that it replaces. A personal or service account key is scoped either to one workspace, where it works only in that workspace, or to the organization, where it works in several. Choose the old key's workspace when creating the new key. Depart from that only if the integration needs more than one workspace.